**Which endpoint returns the workflow my Managed Agents agent wrote?**

*I turned on dynamic workflows in Claude Managed Agents and the run finished. I've been through the sessions API looking for a GET that returns the workflow the agent authored. Where is it?*

There isn't one. In Claude Managed Agents (beta, `managed-agents-2026-04-01`), a dynamic workflow is written by the agent when it starts a workflow run, and the API exposes it on no endpoint and no event stream. Your client can't fetch it directly.

You can read what surrounds it: the run's and phases' names and descriptions in `workflow_run.created`, each thread's first input, and the system prompt of each agent the workflow defined. For the workflow text itself, you ask the agent to print it, which takes a paid turn in the session.